A novelist has kept a Claude project for her fantasy series for a long time, filled with drafts, maps and character notes. She has heard that projects can now hold far more, and she assumes the improvement applies only to new ones, so she has set aside a weekend to recreate hers and re-upload every file.

That rebuild is unnecessary. The larger capacity comes from retrieval augmented generation (RAG) for projects, where Claude searches uploaded documents and retrieves the relevant parts. All existing Claude projects benefit from RAG automatically once their project knowledge exceeds context limits. On a paid plan (Pro, Max, Ultra, Team, or Enterprise), she can open the project she already has and add the manuscript of the next book. Claude switches modes when the size calls for it, and a visual indicator shows that the project is RAG-enabled.